**The Testing status for organizations limited to billing customers**

**Testing** is an OAuth app status that matters in Linked billing, a beta Claude Platform OAuth feature. It concerns organizations that Anthropic has limited to billing customers, which must bill each model request to a linked user profile (a record standing for a customer). While the app's status is **Testing**, such an organization can bill a user profile linked to the organization that owns the app. Under any other status, the Claude API refuses those requests with `linked_billing_required`.